# What Claude Models on Google Cloud (Anthropic managed) is and how an account comes together

Claude Models on Google Cloud (Anthropic managed) is the Claude API, operated by Anthropic and reached through a Google Cloud project. Anthropic runs the service, while Google Cloud takes care of access and billing. It is one of two Google Cloud offerings for Claude models, so the "Anthropic managed" label matters when identifying which one a project uses.

An account is built in four steps:

1. Subscribe in Google Cloud Marketplace.
2. Enable the services on the project.
3. Set up the Anthropic organization.
4. Open the Claude Console.

Step 2 covers two services with different jobs. The first, `claude.googleapis.com`, serves the API and also defines the Identity and Access Management (IAM) permissions. Without it, calls fail. The second, `anthropic-managed-claude.cloudpartnerservices.goog`, is the Marketplace service that attributes a project's usage to the subscription. Both belong on every project that makes calls.

The setup produces a new Anthropic organization for the Google Cloud project. That organization stands apart from any other Anthropic organization the company holds, and a Claude Enterprise organization is no exception.

Step 4 yields a value that the whole team depends on: the workspace ID. It is found in the Claude Console, and every person who calls Claude Models on Google Cloud (Anthropic managed) needs it, so whoever completes setup copies it and passes it to the developers.

A further project does not start again at the Marketplace subscription. The steps are repeated in that project from step 2 onward: enable the services, set up the Anthropic organization, and open the Claude Console.